Oluwaseun has been pasting his secret key straight into a notebook cell and deleting it before he shares the file with teammates. He is starting on a ticket classifier and wants a cleaner way to connect to Claude.

The Anthropic Python SDK reads the key from an environment variable. The Claude Cookbook guide "Classification with Claude" (published May 19, 2024) sets up its client and model name like this:

```python
import os
import anthropic

MODEL = "claude-haiku-5-5"
client = anthropic.Anthropic(
    # This is the default and can be omitted
    api_key=os.getenv("ANTHROPIC_API_KEY"),
)
```

Taking the key from `ANTHROPIC_API_KEY` is what the client does by default, so Oluwaseun may leave out the `api_key` argument and write `anthropic.Anthropic()`. Once the variable is set in his environment, the notebook holds no key. The `MODEL` constant names the guide's model, `claude-haiku-5-5`.